Priya maintains four backend services and handed Claude a dozen cleanup tasks one morning. She closed the panel on the right to read the conversation more comfortably, and now she can't find where the running tasks are listed.

She is working in a Claude Code project, a feature in public beta on Pro, Max, Ultra, Team, and Enterprise plans, found at claude.ai/code or in the desktop app's Code tab. A project is one ongoing conversation in which Claude starts a thread for each task. The panel she closed is the Overview pane, which sits beside the conversation and tracks those threads. It is already open the first time a new project is opened. To bring it back, she clicks the side panel button at the project's top right. While the pane is closed, that button shows a dot whenever a thread is waiting on her.